For each hour, the Claude Console plots the highest number of uncached input tokens per minute (ITPM) for the selected model, next to the current ITPM rate limit and the percentage of input tokens that were read from the cache, known as the cache rate. Users in the Developer, Billing, or Admin role find this on the Usage page at platform.claude.com/usage, in the chart titled "Rate Limit Use + Caching - Input Tokens".